**`OTEL_LOG_RAW_API_BODIES` and Code Mode in Claude Code**

`OTEL_LOG_RAW_API_BODIES` exports Anthropic Messages API request and response JSON as Claude Code telemetry events, but in Code Mode those bodies may not contain everything a backend can receive. Output that the bodies lack can reach the backend through two other variables: `OTEL_LOG_TOOL_DETAILS`, which logs tool parameters, and `OTEL_LOG_TOOL_CONTENT`, which logs tool content in the `tool.output` span event and requires tracing.